**Q: Before kicking off a batch of Canva designs with Anthropic's canva-creator skill, how would I estimate the API calls and the time?**

The skill's Canva API reference, in the small-business plugin, gives a pre-flight budget formula. It counts the rows headed for Canva and the candidates, or design options, made for each:

```
total_designs = (Canva-bound rows) × (candidates per row, default 3)
total_api_calls ≈ total_designs × 5
generation_time ≈ (total_designs / 12) minutes
```

Eight rows at the default give 24 designs, roughly 120 API calls and about 2 minutes. The divisor comes from the recommended pacing that the skill's Stage 3 uses: 3 candidates per row, one row at a time, with a 30-second gap between rows. The reference puts that pace at about 12 designs per minute.